**Q: Fixed the email mapping in OneLogin. I figure the regular sync will pick it up for our existing Claude users. Correct?**

It won't. An incremental sync leaves existing records untouched after an attribute mapping changes, so the provisioning cycle needs a full restart. Open the Claude app's Provisioning tab in OneLogin and run the Re-sync or Sync All option. For individual people, go to Users → [User] → Applications, find the Claude app and use Re-provision. When the re-sync doesn't seem to start, try removing the affected people from the app and assigning them again. These steps are for Claude Enterprise plans and Console organizations that provision seats through SCIM.